**Forty years of newsletters in one text dump**

A local history society has concatenated decades of newsletters into one 420 MB plain text file. Its volunteer developer checks the size against the upload cap, sees room to spare, uploads it successfully, and then gets an error on the first question asked about it.

Two different ceilings apply on Claude Platform. The Files API accepts files of up to 500 MB for storage. A `/v1/messages` request that references the file must also fit the context window, the amount of content the model can take in for a request. When the referenced file is larger than that window, the request is rejected with a 400 error. A 500 MB plain text file is the typical example: storable, but too large for a prompt.

The society can upload the newsletters as smaller files, for example by year, and reference only the `file_id` values that a question needs.